# Five Misconceptions About Speed in Claude Server-Side Fallback

In server-side fallback, the Claude API itself tries other models after a refusal. Each model is an entry, and each try is an attempt. These beliefs about fast mode (`speed: "fast"`) cause surprises.

**"A fast request always falls back at fast speed."** An entry with no `speed` runs fast, and is billed as fast, only under three conditions: the request sets `speed: "fast"`, you have fast mode on that model, and the model's fast mode rate limit isn't reached. Failing any one of them gives standard speed.

**"The request's `speed` has the last word."** A `speed` on the entry overrides it. The exception is `fallbacks: "default"`, where no entry can carry `speed`. Controlling speed per attempt requires naming your models.

**"`null` always means standard."** It does with the `server-side-fallback-2026-07-01` beta. Under `server-side-fallback-2026-06-01`, `null` counts as not set, so the attempt goes fast wherever fast mode is available and has room.

**"`"fast"` on an entry is a preference."** It is a requirement, with no downgrade. If the named model has no fast mode, the entire request returns a 400 error. If your fast mode limit on that model is 0 or used up, you receive the previous refusal in place of an answer.

**"One attempt costs one request."** An attempt that is refused at fast speed and then runs at standard speed is counted twice against that model's requests-per-minute limit.